Choosing a camera in the Zoom Video SDK for Windows involves `getCameraList()`, whose `IZoomVideoSDKCameraDevice` entries expose `getDeviceId()`, `getDeviceName()` and `isSelectedDevice()`, and `switchCamera(deviceId)`. Those calls sit beside `startVideo()`, `stopVideo()` and `startVideoCanvasPreview(hwnd, aspect, resolution)` on `IZoomVideoSDKVideoHelper`. For sound, the Zoom plugin's guide in knowledge-work-plugins lists `getMicList()`, `getSpeakerList()`, `selectMic()` and `selectSpeaker()` for devices, `muteAudio(user)` and `unmuteAudio(user)` for muting, and `startAudio()` and `stopAudio()`, all of which belong to `IZoomVideoSDKAudioHelper`.